`af-south-1` (Cape Town), `il-central-1` (Tel Aviv), `me-central-1` (UAE), and `sa-east-1` (São Paulo) are AWS regions where the Messages API on Claude in Amazon Bedrock lists one endpoint type, Global. Global routes requests dynamically across all available regions. None of these four lists a geographic inference profile (US, EU, JP, or AU), and none is marked "In-region only", the label for direct single-region routing without an inference profile.